The inventory-planner skill in Anthropic's Small Business plugin can compute a seasonal factor, a multiplier based on last year's sales, either per item or per category. For items with thin individual history, it tells Claude to prefer category-level factors. Its reasoning is that the year-ago numbers of a single SKU (one individual stock item) are noisy, while the numbers for the category are not.